**A shortlist of 5-10 ideas, ranked for research**

Between 5 and 10 stock ideas, summarized on one page apiece, form the core of what a user receives at the end of a screening run. Alongside them come a table that compares every idea, a written record of the criteria and methodology used, and an ordering that says which names deserve research first. That package is the last step's output in the idea-generation skill of anthropics/financial-services.